**Q: Our team has built up a big library of custom subagents, and Claude Code now shows a warning about their descriptions. What triggers it, and do we have to delete agents?**

The warning appears when the combined descriptions of your subagents exceed 15,000 tokens. Built-in subagents such as Explore and Plan aren't counted, only the others. Descriptions are what Claude uses to decide when to delegate a task, and they take up context.

The fix is editing rather than deleting. Trim the `description` field of each subagent so that it states briefly what the agent is for, then move the detail into that subagent's system prompt. A system prompt loads only when its subagent runs.